A concert-ticketing company sends all outbound API traffic through a proxy that tags each request by URL path for its usage dashboard. The developer adding a seat-recommendation agent wants the tag to show each path's data handling status, and has so far labeled only the path for conversations.

Two more paths need the label. For Claude Managed Agents, which is in beta on the Claude API and Claude Platform on AWS, the status applies to three endpoints:

```
/v1/agents
/v1/sessions
/v1/environments
```

All three share the same wording. Managed Agents is not eligible for zero data retention (ZDR), except for self-hosted Managed Agents under Legacy ZDR, and it is not eligible for HIPAA. The HIPAA status extends to every Managed Agents sub-feature, including webhooks, the notifications sent on major state changes. The tag for `/v1/sessions` can add that sessions are stateful and that transcripts persist until the developer deletes them.